Most workloads that use Claude in Microsoft Foundry are directed to one of its two hosting options, the one named "Hosted on Azure". A developer who wants a US Data Zone Standard deployment also arrives at this option, since it supports that deployment type alongside Global Standard. Before choosing it, the developer should confirm that the desired model is included, because only some Opus, Sonnet and Haiku models are available with Azure hosting.